To find out which members, products, or models account for usage and estimated spend in Claude for Government, an Organization Owner has a dedicated place to look, and the numbers there can be exported as a CSV file. Members see no change from this feature. The view, which Anthropic's Claude changelog introduced on Dec 17, 2026 and labelled beta, is called the Breakdown tab.